What Claude Tag remembers in Slack builds up for a team, not for the particular person who happened to ask. The place determines it, just as the place determines what Claude can access. While working in #platform-eng, for instance, Claude reads the notes belonging to #platform-eng, and a private channel has a set of its own in the same way. These per-channel notes are called channel memory.